**Q: I remember qpdf being able to chop a long PDF into chunks of several pages in one command. Am I remembering that correctly?**

Yes. qpdf, a command-line tool for manipulating PDFs, has a `--split-pages` option for this. The pdf skill's REFERENCE.md in Anthropic's anthropics/skills repository lists the following command, among its complex page manipulations, for splitting a PDF into groups of pages:

```bash
qpdf --split-pages=3 input.pdf output_group_%02d.pdf
```

In this example the option is given the value 3, the file being split is `input.pdf`, and the output name is the pattern `output_group_%02d.pdf`.